# Zero data retention and prompt export

Zero data retention can be combined with Full content, the Claude API OpenTelemetry mode in which spans include prompts and responses. For Messages API requests, the content being exported stays only in the API's memory until the API delivers it to the destination. The picture differs for Claude Managed Agents, which isn't eligible for zero data retention. Using OpenTelemetry with Managed Agents makes no change to how its data is retained.